At 11 pm, someone fills out the contact form on a dog trainer's website asking whether she works with anxious rescues. She wants a quick, useful reply prepared, but she does not want anything sent in her name while she sleeps.

In Anthropic's Small Business plugin, the inbox-manager skill hands web form notifications, inbound inquiries, and "do you handle…" questions from strangers to the `speed-to-lead` skill. That skill qualifies the lead, writes the instant reply with real meeting times, and flags hot leads for a human.

The inquiry remains draft-only after it is handed off. `speed-to-lead` never sends on its own, so the trainer's reply waits for her yes like every other draft from the inbox. In the words of the inbox-manager skill, "The handoff moves the qualifying work, not the send permission."